**Attribution attributes on `claude_code.api_request`**

`agent.name`, `skill.name`, `plugin.name`, `marketplace.name`, `mcp_server.name` and `mcp_tool.name` are attributes of Claude Code's OpenTelemetry event `claude_code.api_request`. They provide skill, plugin, agent and MCP attribution for the request. When a mod from outside the official marketplace and built-in bundle calls `$.model`, `marketplace.name` is also present, but its value is redacted to `"third-party"` unless this variable is set:

```bash
export OTEL_LOG_TOOL_DETAILS=1
```